"Regulators we watch" is one of the groups in the practice profile of the regulatory-legal plugin, from Anthropic's claude-for-legal repository. It lists the agencies, bodies, SROs (self-regulatory organizations) and state regulators that are in scope for the user. It also records which of them are "leading", meaning most likely to drive policy impact, and which are "monitor". Users can adjust it through `/regulatory-legal:customize`.